Being idle is normally enough for a thread in a Claude Managed Agents multiagent session (beta) to be archived, even when it is idle on `requires_action`. One group of threads falls outside that rule. For as long as the run they belong to remains open, archiving them is not possible, idle or not. These are the threads of a dynamic workflow run, which an agent starts for tasks made of many pieces.